All a university lab's developer has is an address, `https://api.githubcopilot.com/mcp/`, and a wish for the lab's thesis-code assistant to reach the tools behind it. The question is where in the PHP code that address goes.

In Claude Managed Agents (beta), a tool server reached by address is a URL-based MCP server, and it is declared on the agent. The PHP SDK class is `BetaManagedAgentsURLMCPServerParams`, placed in the `mcpServers:` array of `$client->beta->agents->create()`:

```php
use Anthropic\Beta\Agents\BetaManagedAgentsMCPToolsetParams;
use Anthropic\Beta\Agents\BetaManagedAgentsURLMCPServerParams;

$agent = $client->beta->agents->create(
    name: 'GitHub Assistant',
    model: 'claude-opus-5-6',
    mcpServers: [
        BetaManagedAgentsURLMCPServerParams::with(
            name: 'github',
            url: 'https://api.githubcopilot.com/mcp/',
        ),
    ],
    tools: [
        BetaManagedAgentsMCPToolsetParams::with(mcpServerName: 'github'),
    ],
);
```

The declaration has a name and a URL. No token is passed there, since auth belongs in a vault that a session attaches later. This form needs PHP SDK 1.0.0 or later; earlier versions require a `type:` argument on most `::with()` calls.